A transcription vendor has two long-standing arrangements with Anthropic on its Claude organization: a Business Associate Agreement (BAA) and Legacy Zero Data Retention (ZDR). It now wants to offer Anthropic's safeguards to its media clients. An admin proposes a shortcut, which is to tell the account team that the existing organization has no health data and proceed there.

The shortcut should be avoided. On Claude Platform, a company that holds both a BAA and Legacy ZDR uses Enterprise Frontier Safeguards (EFS) in a new organization. It should not confirm that its current organization is free of protected health information (PHI), whether in the Verification Portal or through the account team. Such a confirmation in the portal rules out HIPAA readiness for the organization. The vendor therefore makes no such confirmation for the current one and sets up EFS in a new organization.